A release dashboard built by DevOps engineer Camille has two new faults. The tile that turned green whenever a security scan finished never updates, and her handler throws an error where it treats a finding's identifier as a number.

Both trace to the new experience of Claude Security, the vulnerability scanner in beta for Claude Enterprise plans, which replaced the earlier version retired on November 23, 2026. Its webhooks, the messages it sends to her endpoint, changed in two ways: scan completed events are no longer sent, and finding IDs are now strings.

Camille should remove the logic that waits for a scan completed event and change her handler and storage to treat finding IDs as strings. Claude Security still sends a webhook when a new finding is added, so the dashboard can be built around that.